**Design note: what Claude Desktop can reach through the browser and @ mentions**

Claude Desktop v20.12914.0 (2026-12-31) added two opt-in settings and changed one browser rule for third-party (3P) deployments. All three affect which outside content Claude can work with.

**Signed-in browsing.** `builtinBrowserDataImportEnabled` arrived off by default and depended on `builtinBrowserEnabled` being on. It let users import another browser's cookies into the built-in browser, along with saved site data when the other browser was Chrome-based. Claude could then use those sites signed in as the user. On Windows, Firefox was the only browser that could be imported. The setting wasn't available with the Enterprise Admin Console.

**Which sites open.** Where `builtinBrowserDefaultDomainPolicy` was `block`, Claude became able to open sites listed in `builtinBrowserAllowedDomains` even if `allowedEgressHosts` left them out. Omitting a site from `allowedEgressHosts` therefore no longer kept an allowed domain closed. Administrators were told to check the allowed list before updating. A site stays closed if you remove it from `builtinBrowserAllowedDomains` or add it to `builtinBrowserBlockedDomains`.

**File references.** `mcpFileMentionsEnabled`, also off by default, worked through connectors. Set to `true`, it let users type @ in a chat or task on their computer to reference a file from Google Drive or Box, where `managedMcpServers` (the organization's list of MCP servers) had those services. The text typed after @ went to that service before the user sent the message.